Sensitivity label blocking, an Enterprise plan feature, narrows what lists and searches return in Claude for Outlook. They leave out email that has a blocked Microsoft Purview label and email whose label cannot be read. While the organization blocks at least one label, searches of the whole mailbox also skip Deleted Items and Junk Email, and Claude may not be able to list subfolders.